Underneath Claude, Anthropic's AI assistant for life and work, is a model that went through fine-tuning and training with reinforcement learning from human feedback (RLHF). That model belongs to a class of AI systems trained on enormous quantities of text and built with many parameters. Members of the class can summarize, answer questions, produce human-like writing and more. They are called large language models, or LLMs.